**`/v1/tunnels`**

`/v1/tunnels` is the path of the Tunnels REST API for MCP tunnels on Claude Platform, a feature in research preview. Its operations fall into three groups:

- Tunnels: create, list and archive.
- Certificates: register CA (certificate authority) certificates.
- Tunnel token: reveal it or rotate it.

Calls authenticate with an access token from Workload Identity Federation that carries the `workspace:manage_tunnels` scope.